# `allowed-tools` in a Claude Code skill

`allowed-tools` is a field that a Claude Code skill can define to list tools. Invoking that skill gives Claude temporary access to the listed tools without approval for each use. The grant covers only those tools: permission settings continue to govern the baseline approval behavior for every other tool. One exception applies by origin, because Claude Code ignores `allowed-tools` in a skill that comes from an MCP server.